**Subdirectory `CLAUDE.md` loading on Bash file views (Claude Code)**

Subdirectory `CLAUDE.md` files and path-scoped rules are loaded by Claude Code when Claude views a file they apply to with a single-file Bash viewing command. The command must run on one file with no pipes or redirects, for example `cat notes.txt`. The viewing commands are `cat`, `nl`, `bat`, `batcat`, `head`, `tail`, `sed -n 'X,Yp'`, `grep`, `egrep`, `fgrep`, and `rg`, the same ones that let Claude edit a file without a separate Read.